**Could someone show me a complete curl command for making a new Workspace through the Claude API?**

Send a POST with a JSON body to the Create Workspace endpoint, passing your API key as a bearer token:

```bash
curl https://api.anthropic.com/v1/organizations/workspaces \
    -H 'Content-Type: application/json' \
    -H 'anthropic-version: 2026-10-21' \
    -H "Authorization: Bearer $ANTHROPIC_API_KEY" \
    -d '{
          "name": "Workspace Name",
          "display_color": "#6C5BB9",
          "external_key_id": "ekey_01SDCCSbTxrXDpWc1phhtcfK",
          "tags": {
            "env": "prod",
            "team": "platform"
          },
          "user_profile_id": "uprof_01SDCCSbTxrXDpWc1phhtcfK"
        }'
```

Only `name` is required. Setting `external_key_id` requires customer-managed encryption keys (CMEK) to be enabled for your organization, and an attached key cannot be detached or replaced. A user profile set through `user_profile_id` can't be replaced or removed later either. Tag keys may not begin with `anthropic`.